An adjusted p < 0.05 is the cutoff that decides which gene set enrichment results reach the LLM (large language model) tools that interpret them, in one plugin from the Claude marketplace. Results that miss this threshold of statistical significance are not returned, even though the plugin's listing says that it covers all available gene set libraries from Enrichr. The plugin that applies this filter is Tianqi Tang's Enrichr MCP Server.